For feature flag work in GrowthBook, the open source feature flagging and experimentation platform, an AI assistant has six tools available. Creation is covered by `create_feature_flag` and `create_force_rule`. Retrieval and listing are covered by `get_feature_flags`, `get_stale_feature_flags` and `list_feature_keys`, and the sixth tool is `generate_flag_types`. The set belongs to the GrowthBook MCP Server, listed in the Claude marketplace.